**Q: My chatbot calls Claude through Amazon Bedrock, and users stare at a blank screen for ages before the answer shows up. Is there a way to fix that?**

Yes. Switch to the `converse_stream` function. Waiting for a complete response can leave a chat user looking at nothing for 10-30 seconds, while people using a chat interface expect output to start appearing immediately. `converse_stream` streams the text as Claude generates it, sending back pieces as soon as they are available instead of holding everything until the end. In Python, where `client` is your Bedrock client, `messages` is the conversation and `model_id` identifies the model, the call is:

```python
response = client.converse_stream(messages=messages, modelId=model_id)
```

You then read the pieces from `response["stream"]` and show them to the user as they arrive.